**Letting Claude work beyond the conversation**

Members of a Claude Enterprise organization might want Claude to consult records held in a separate system, or to execute a program from the command line. Each need has a matching component. A Model Context Protocol connection to another system's tools and data is the MCP server component, while a command-line program made available for Claude to run is the CLI component. Either or both can be packaged, alongside any mix of other components, in the unit that extends Claude for members: the plugin.